Severity and likelihood ratings are only as precise as the calibration behind them. If a legal team's risk calibration in the plugin's CLAUDE.md config file is thin, Claude is told to take the user's gut judgment for the triage, to state that the calibration was thin, and to avoid false precision. This rule belongs to the risk triage step of `/matter-intake`, the new-matter skill of the litigation-legal plugin in anthropics/claude-for-legal.